Students upload a semester of lecture notes to a study guide generator, and the uploads range from five pages to several hundred. The developer wants the longest guide Claude can produce each time, so the code measures the input, subtracts it from the context window (the token space a model has for a request), and asks for the remainder. The arithmetic needs attention whenever the prompt changes.

A stop reason added to the Claude API on September 29, 2025 made that step unnecessary. A stop reason reports why a response ended, and the new value was:

```
model_context_window_exceeded
```

It allowed a request for the maximum possible tokens without calculating input size first. The generator can drop its measuring step, ask for the maximum, and handle `model_context_window_exceeded` alongside the other stop reasons it already checks when a guide comes back.